**`401 authentication_error` after a Linked billing token refresh**

`401 authentication_error` is the response to a request that uses a Linked billing customer's earlier access token a few minutes after a refresh has replaced it. Seeing it is one of two confirmations that the token is limited to its customer. The other is `400 invalid_request_error`, returned when a request made with the customer's token names another of your user profiles. A user profile is what a connection ties a customer's Claude organization to. Both checks apply to Claude Platform OAuth, a Beta Service.